A portal rendering the merchant agent from Anthropic's `commerce-agents` repository can follow work while it happens. Status lines from the analysis delegate arrive as `progress` events during a `run_analysis` run. Whenever a change moves, its entire record arrives in a `change_update` event, and the preview card is sent as well when a `stage_*` call succeeds. A component whose call is mid-stream comes through `ui_partial`, whereas payloads that have been validated and enriched come through `ui`. The `merchant_agent_runtime` package yields these events, and their types are listed in `commerce_common/streaming.py`.